**One request is not enough after replacing an advisor**

Suppose a Claude Opus 5.6 conversation gets a new advisor `model` on its fifth request. The Claude API enforces the history-editing check on that model for every account, and the edit to the beta advisor tool invalidates earlier thinking blocks. Adding a workaround to the fifth request alone leaves the job half done, because the sixth, the seventh and all further requests need it as well. The same holds after removing the tool or changing its `caching`. The value to keep sending, under beta `thinking-binding-controls-2026-08-01`, is `"drop_block"` for `thinking.block_binding.prefix_mismatch_behavior`.